**First match wins: placing a two-team policy in Claude apps gateway**

Because Claude apps gateway stops at the earliest matching policy by default, a developer who belongs to several groups gets whichever entry appears highest. For someone who should be able to bill two teams, this leads to two requirements in `gateway.yaml`. The entry for their pair group, such as `team-platform-and-data`, has to sit ahead of the `team-platform` and `team-data` entries. It also has to permit each team's model id, for example `platform-claude-opus-4-8` and `data-claude-opus-4-8`, in `availableModels`.